A development manager at a game studio leads eight programmers who all have access to Claude Code. Totals for the whole studio do not tell him how each person is using the tool, and he would like a per-person picture before his next round of one-on-one meetings.

The answer is team insights, one part of Activity Metrics, the productivity metrics tracking that comes built into Claude Code. Team insights show individual developer metrics, including average daily spend and lines per day. The manager can look at each programmer's average daily spend and lines per day instead of relying on an aggregate figure. Anthropic's guide "Scaling agentic coding across your organization" lists this insight, and the same guide describes lines of code as a notoriously spotty metric.